An engineer at a logistics company runs an agent that pulls shipment records through a connected MCP (Model Context Protocol) server and also searches files with `grep`. He is hunting for the setting that handles oversized results, and he assumes that it counts tokens and covers only the MCP calls.

In Claude Managed Agents there is no switch to find, because moving a large tool output to a sandbox file requires no configuration. His two assumptions are also off. The threshold is 100,000 characters, measured in characters rather than tokens; "roughly 25,000 tokens" is only an approximate equivalent. It applies to built-in agent tools such as `grep` and `bash` as well as to MCP tools. A shipment query or a file search that passes the threshold reaches the agent as a truncated preview plus a file path, which the agent can open with `read`.